A cost accountant sees that the hours booked on closed jobs land almost exactly on the planned time, job after job. She doubts that anyone clocked them.

The backflush check in the data-consolidate skill, part of the Claude for Manufacturing plugin, tests for this. It runs in code on every actuals row and sets

```
actuals_confidence: probable_standard
```

when either condition holds:

- actual run hours ÷ quantity matches the routing's run standard (the planned run time for the operation) within 1%;
- two or more work orders for the same part and operation agree on run hours per unit within about 1%.

The skill's reasoning is short: "Real shop time is not that tidy; an ERP posting the standard is." A flagged row probably repeats the planned figure instead of recording time measured on the floor.